**`GET /v1/models` on a Claude Code LLM gateway**

`GET /v1/models` is an endpoint that an LLM gateway for Claude Code may serve but is not required to. When the gateway serves it, Claude Code can populate its model picker from the gateway through a feature called model discovery. Model discovery treats any redirect as a failure, so the gateway should answer at its address directly.

```
GET /v1/models
```